**Two of us queried the same workspace service account through Terraform. My API key was refused outright, while my colleague's login got "not found". Why the mismatch?**

Both of you lack the access, and the Claude API reports it differently by credential type. For service accounts, workspace service accounts and federation resources, an API key used with the Anthropic Terraform provider gets a clear refusal. A login or federation profile without the `org:admin` scope gets "not found" instead.

Your colleague's answer therefore doesn't show that the account is missing. They should check two things: whether they signed in with `--scope org:admin`, and whether they are still an organization admin. A login that holds `org:admin` also gets "not found" once its person is no longer an organization admin.